**Controlling model location when creating an agent on Amazon Bedrock**

To control where the model runs for a Claude Managed Agents agent on Amazon Bedrock, where the product is in beta, you can't use the inference geo setting, since the platform doesn't offer it. The location comes from the start of the model ID: `us.`, `eu.` and `global.` are examples of such prefixes. That prefixed ID is an inference profile ID, like `us.anthropic.claude-sonnet-5-5`, and it goes in `model`. It is one of two things every new agent needs on Amazon Bedrock. The other is an IAM role, given in the required `execution_identity` field.